**Whose network identity appears when Claude loads a site?**

It is that of your own executor, the application code driving the browser, because the browser sits in your environment. The same arrangement determines what the Claude API receives: page content arrives there solely through the tool results your application sends back. Products built this way should tell end users about the relevant risks and get their consent before the feature is enabled. This is how the browser use tool, a client toolset of type `browser_toolset_20260801`, operates.